**`mode` set to `ro` on an SSH host**

Setting `mode` to `ro` on an `allowedWorkspaceFolders` entry makes Claude Desktop send Claude Code, on a Linux or macOS SSH host, permission rules that deny edits under that path. This needs Claude Desktop 2.31226.0 or later; earlier versions allow the folder without making it read-only. The rules are Claude Code's own checks on what Claude does. Neither the SSH user nor other programs under that account are bound by them, so protect a folder that must not change with the host's file permissions.